**An approval step that blocks everything**

Lukas wanted a person to sign off whenever his data-entry agent submits form values. He added a check for that one action, and now even screenshots are refused.

His function returned nothing for the other actions. In the Anthropic Python SDK's browser toolset, the `confirm` option is a `(context) -> bool` callback asked before every call. Only `True` approves, and any other answer, `None` included, refuses the call. Members (the individual browser actions) that he does not gate must return `True`. Raising `ToolError` lets him word the refusal.

```py
import json
from anthropic.tools import ToolError
from anthropic.tools.browser import BetaConfirmContext

def confirm(context: BetaConfirmContext) -> bool:
    if context.member != "form_input":
        return True
    page = json.dumps(context.tab_url) if context.tab_url else "an unknown page"
    detail = json.dumps(context.input.to_dict(), indent=2)
    if not ask_user(f"Allow {context.member} on {page}?\n{detail}"):  # his own prompt
        raise ToolError("A reviewer declined this form input.")
    return True
```

With `confirm` left unset, nothing is asked.